**A redirect with no `iss` parameter during MCP sign-in**

An authorization server's redirect back to Claude Code might carry no `iss` parameter, the value that identifies the issuer during an OAuth sign-in to an MCP server. Such a sign-in gets through Claude Code's issuer check, with one exception that depends on the server's OAuth metadata. The absence of `iss` causes Claude Code to fail the sign-in when that metadata sets `authorization_response_iss_parameter_supported`.